A new field that gets dropped quietly is the kind of bug that justifies a tripwire test, a test that fails when a hand-written list and its generated type no longer match. Lists where a missed member would cause no bug don't need one. The preferred approach avoids a complete list of generated fields, variants or names, by writing code that passes along whatever it doesn't handle. Generated types are favored over hand-written copies, and generated constants over string literals where the language has them. This guidance is part of the anthropic-sdk-rust `CLAUDE.md`.